Priyanka, a project coordinator, asked Claude to reorder her morning digest, but the panel on her phone's home screen looks the same and now shows "Update." The panel is a custom widget from Claude for Android, in beta on Pro, Max, and Ultra. Changes to these widgets usually install by themselves. When "Update" appears, the old version keeps running until she updates the widget.

Two situations bring up that option. One is a widget with a scheduled task, which is how Claude produces content like her digest. The other is a change requested on another device, when the widget uses a connected app or Claude, or sends the user's text to a website.

Separately, a new version that needs more access asks before it updates.